**`slab/` objects, `active` status, and read-backs compared**

`slab/` and `safeguards-data/slab/` are the prefixes to watch after attaching a customer-owned Amazon S3 bucket under Enterprise Frontier Safeguards (EFS, beta): new objects under either one confirm that the attach has taken effect. The bucket's `active` status doesn't confirm it, and neither does reading the workspace back. The object check has one exception. When another workspace already sends data to the bucket, new objects don't show that this attach is in effect, so ask your Anthropic account team before sending real traffic.